Each MCP Server in the Model Context Protocol (MCP) works as an interface to an outside service. GitHub, AWS, and databases are examples of such services. The server wraps the service and exposes pre-built tools, which are functions that Claude can call to get tasks done. A GitHub MCP Server, for instance, offers tools that call GitHub, so the developer does not write that integration code.